**Textbook passage: from a supplied token to a per-agent token**

One way for an agent to reach a protected MCP server is with a token that you supply. Self-hosted Claude Managed Agents has a beta alternative within agent identity, called workload authorization grants (WAG), in which your server gets an OAuth access token for each agent in place of yours.

The exchange has two moves. First, the server signs a grant: a short-lived JSON Web Token (JWT) whose subject of identification is the agent and not a user. Second, the server takes that grant to the authorization server protecting the MCP server and trades it for the access token.

Because the grant identifies an agent, the question of who benefits from the token becomes the question of who can drive the agent. Anyone who can start or message the agent's sessions uses its access. The scope requested on your side is a weak boundary, since by default every caller holding a role on your server can create agents and vaults and thereby choose a scope. The limits are therefore set by the authorization server. Suppose a team means to admit only its ticketing agent but the rule is written more widely than that one agent; other agents are then admitted too.

The token also leaves your hands once it is sent. The receiving MCP server is able to use it, hand it to another party, or place it in a tool result, after which it becomes part of the session history. For that reason, the MCP servers you list should be only those run by an operator you trust.